**What do the catalog files look like for stable and latest channels of a Claude Code plugin?**

Each release channel is its own `marketplace.json`. Here is the stable one, which installs `code-formatter` from the `stable` branch:

```json
{
  "name": "stable-tools",
  "owner": { "name": "Your Org" },
  "plugins": [
    { "name": "code-formatter", "source": { "source": "github", "repo": "your-org/code-formatter", "ref": "stable" } }
  ]
}
```

The early-access catalog differs only in its name and ref:

```json
{
  "name": "latest-tools",
  "owner": { "name": "Your Org" },
  "plugins": [
    { "name": "code-formatter", "source": { "source": "github", "repo": "your-org/code-formatter", "ref": "latest" } }
  ]
}
```

Someone who adds `stable-tools` gets the plugin from `stable`, while a person who adds `latest-tools` gets it from `latest`. The names must differ because Claude Code identifies a marketplace by its `name`.